"Which credential should my service use?" asks a developer at a museum who is building an audio-guide tool in which Claude drafts exhibit descriptions. A colleague has mentioned that there is more than one sort, and she doesn't want to wire in the wrong one.

Claude Platform has two kinds of API key, and they do different jobs. A Developer API key calls Claude. An Admin API key manages an organization. Her tool sends requests to Claude and uses the replies, so it needs the Developer API key.

She creates one in the Claude Console on the API keys page (`platform.claude.com/keys/api-keys`) by clicking **Create key**, which works provided her role allows it. She then sets the key in the `ANTHROPIC_API_KEY` environment variable, where the SDK and the CLI read it.